A remote SSH host can receive an organization's inference credential from Claude Desktop on 3P although the user only typed a first message and never sent it. That occurs from version 20.3155.0, when the folder is already trusted and the app is connected to the host. The cause is early start, which launches a Code session during typing. WSL Code sessions in trusted folders gain early start in the same version. Before 20.3155.0, SSH and WSL sessions wait for the first message.